**Paddle MCP server: tools**

The Paddle MCP (Model Context Protocol) server, listed as the Paddle plugin on the Claude marketplace, provides four tools. Their names are:

- `execute`
- `report_missing_tool`
- `search`
- `show_metrics_chart`

The marketplace page gives these names under the heading "Tools", following its description of what an agent can do across pricing, billing, and integration workflows after connecting to the server over HTTPS.